**Q: I changed our Claude Desktop inference provider in the Enterprise Admin Console to Claude Models on Google Cloud (Anthropic managed), and my model list vanished. Is that a bug?**

It's expected: changing the inference provider clears the **Models** settings. Whichever authentication method you use, enter the settings you still want again, and update any permission policy that selects models.

This provider needs at least one full model ID under **Models**, such as `claude-sonnet-5-5`, when you authenticate with in-app Google sign-in, gcloud sign-in, or a credentials file. Model IDs are the same as on the Claude API. The exception is a helper script, an executable that prints a Google access token. With that method Claude Desktop finds the models, so listing one isn't required.